Cloud Audit Logs on Google Cloud includes Data Access logs, and turning those on is how Skills API requests are audited on Claude Models on Google Cloud (Anthropic managed). The Skills API manages Agent Skills and their versions. Data Access logs have a gap, since they can miss actions taken in the Claude Console. To cover Console actions, turn on the Compliance API and read its Activity Feed, which records Skill and Skill version creations and deletions while it is on.